`container.skills` in a Claude Messages API request holds a list, so one call can load several Agent Skills (folders of instructions, scripts and resources) for a complex workflow. Entries of type `anthropic` (pre-built) and `custom` (uploaded by you) can sit side by side. The request also needs the code execution tool. In Python:

```python
client = anthropic.Anthropic()

response = client.messages.create(
    model="claude-opus-5-6",
    max_tokens=4096,
    container={
        "skills": [
            {"type": "anthropic", "skill_id": "xlsx", "version": "latest"},
            {"type": "anthropic", "skill_id": "pptx", "version": "latest"},
            {"type": "custom", "skill_id": "skill_01AbCdEfGhIjKlMnOpQrStUv", "version": "latest"},
        ]
    },
    messages=[{"role": "user", "content": "Build a budget workbook and slides that summarize it"}],
    tools=[{"type": "code_execution_20250825", "name": "code_execution"}],
)
```